While setting up a role for the finance team, a new administrator scrolls through the list of feature toggles looking for billing rights, Slack access, and a way to pick which models the team may use. None of them appear there. In Claude Enterprise custom roles, the Capabilities tab covers features such as chat, Claude Code, and web search, and these three other areas have tabs of their own in the role editor.

Admin permissions, which open administrative areas like billing, identity, or privacy without making someone an Owner, are configured on the Permissions tab. Connectors that the organization has added, such as Slack or Google Drive, are configured on the Connectors tab. Model access is configured on the Models tab. The editor opens from Organization settings > Roles.